Halfway through the month, Amina, who handles finances for a chain of three gyms, notices that the marketing team's Facebook spending is running ahead of schedule. The team has also suggested moving money from one campaign to another, and she wants that idea examined before she approves it.

In the Claude marketplace, the Facebook Ads Optimizer - Automations.app plugin offers the `facebook-ads-budget-bidding` skill. Its listing says it reviews four things in Meta Ads: spend pacing (how quickly the budget is being used), cost targets, delivery constraints and proposed reallocations. Amina's worry about fast spending falls under pacing, and the team's suggestion is a proposed reallocation.

The listing also states a firm limit: "no account or budget changes." The skill reviews the spending and the proposal, and the budgets in the gyms' account stay as they are until someone on the team edits them.